**I'm scoping a provisioning tool for a Claude Enterprise client. They want it to add members, create workspaces and set up service accounts. Feasible with the Admin API?**

Only the member part fits. A Claude Enterprise (claude.ai) organization calls the Admin API with an Enterprise Admin API key, which is created in claude.ai. Of the Admin API's core resources, three apply to Enterprise: members, invites and organization info (`/v1/organizations/me`).

The core endpoints for workspaces, workspace members, API keys, service accounts, federation issuers and federation rules don't apply to an Enterprise organization, so drop workspace creation and service account setup from the scope. Enterprise does have endpoints of its own, such as groups and custom-role reads. Its organization roles also differ from those of Claude Console, and include owners and a primary owner.